**`tool_use_meta` in the Claude Agent SDK for TypeScript**

`tool_use_meta` is an optional sidecar on assistant messages in the Claude Agent SDK for TypeScript. Version 0.3.179 added it with display-friendly names for tool calls, so that SDK consumers can render human-readable labels instead of raw wire names. Version 0.3.181 extended it with `tool_use_meta.icon_url`, which is populated from MCP (Model Context Protocol) server directory metadata.